`adaptive thinking is not supported on this model` is a 400 `invalid_request_error` from the Claude API. Adaptive thinking is the mode in which Claude skips thinking on requests that it can answer directly. The error means that the requested model has only extended thinking, which is deprecated. Move to a model that has adaptive thinking, or use extended thinking until you make that move.